**The pilot's shared key is still in use**

Greta's consulting firm tested Claude with a shared key in `inferenceBedrockBearerToken`. She has since added settings for individual AWS logins, yet consultants never see a login page and the app keeps working.

The firm runs Claude Desktop on 3P (third-party) with Amazon Bedrock. Greta is aiming for in-app AWS sign-in through IAM Identity Center, which needs all four `inferenceBedrockSso*` keys. She set only some of them and left `inferenceCredentialKind`, the key that explicitly selects the credential, unset.

In that case the app uses whichever other credential the configuration provides, here the bearer token. If the configuration held no other credential, the app would report that no credential is configured. Greta adds the missing keys. In-app AWS sign-in ranks above a bearer token when both are present, and setting `inferenceCredentialKind` to `interactive` removes the ambiguity.